**Which part of Claude's MongoDB (Self-Managed MCP) plugin helps with pool and timeout settings in my app's database client, and does it depend on my programming language?**

Look at the `mongodb-connection` skill. The Claude marketplace listing for MongoDB (Self-Managed MCP) describes it as optimizing MongoDB client connection configuration, and it names pools, timeouts and patterns as the settings in question. On language, the description says the skill works "for any supported driver language", so it is not tied to a single one. It is a different skill from `mongodb-mcp-setup`, which guides users through configuring key options of the MongoDB MCP server rather than a client's connection.